`client.beta.messages.create` is the Python SDK call used for each turn of a conversation with the Claude API's advisor tool (beta). Here `claude-sonnet-5` is the executor doing the task and `claude-opus-5-6` is the advisor it consults. Between calls, the full `response.content` and the next user message are appended to `messages`.

```python
client = anthropic.Anthropic()

tools = [{"type": "advisor_20260301", "name": "advisor", "model": "claude-opus-5-6"}]
messages = [{"role": "user", "content": "Build a concurrent worker pool in Go with graceful shutdown. Keep it brief."}]

response = client.beta.messages.create(
    model="claude-sonnet-5",
    max_tokens=16000,
    betas=["advisor-tool-2026-03-01"],
    tools=tools,
    messages=messages,
)

messages.append({"role": "assistant", "content": response.content})
messages.append({"role": "user", "content": "Now add a max-in-flight limit of 10."})

response = client.beta.messages.create(
    model="claude-sonnet-5",
    max_tokens=16000,
    betas=["advisor-tool-2026-03-01"],
    tools=tools,
    messages=messages,
)
```